**Each product team wants its EFS data in its own bucket. Feasible?**

*Every team already has a separate workspace.*

It depends on the platform and the storage provider. On Claude Platform and on Claude Platform on AWS, Enterprise Frontier Safeguards (EFS, in beta) lets each workspace use its own customer-owned bucket. You select each workspace's bucket in the Claude Console.

If the buckets will be in Google Cloud Storage, talk to your Anthropic account team before you promise anything to the teams, because Anthropic limits the number of buckets and workspaces there. For Amazon S3 buckets that share one AWS account, each bucket needs its own CloudFormation stack or its own Terraform folder.